Anthropic's case study on CodeWords, Agemo's chat-based workflow automation platform, reported a rise in first-session success among non-technical users. During the open beta, 43% of them managed to build a workflow in a single session, and that share later reached 92%. The case study credited the gain to Claude's intelligence together with the context systems that CodeWords places around the model.